**Plugin availability in a Claude organization**

Availability is the setting that an Owner of a Claude Team or Enterprise organization chooses for each plugin in Organization settings > Plugins & skills. It governs how the plugin reaches members in claude.ai and Cowork, and it has four options: hidden, available for members to install, installed for everyone, or required. The Owner sets it plugin by plugin.